Alongside `citations`, a Claude API `search_result` block (developer content that Claude can cite) has one more optional field, `cache_control`. It takes an object of cache control settings, for example `{"type": "ephemeral"}`. The field sits at the top level of the block, next to the required `type`, `source`, `title` and `content`.

```json
{
  "type": "search_result",
  "source": "https://docs.example.com/style-guide",
  "title": "Style Guide",
  "content": [{"type": "text", "text": "Use sentence case for headings."}],
  "citations": {"enabled": true},
  "cache_control": {"type": "ephemeral"}
}
```